# Pre-release briefing: the Zoom plugin's LLM-powered Team Chat bot

**Subject.** The Zoom plugin for Claude, published in the anthropics/knowledge-work-plugins GitHub repository, describes a Team Chat bot that uses a large language model (LLM) to understand requests. The use case is titled "AI-Powered Team Chat Bot with LLM Integration."

**Where testing falls.** End-to-end testing is the fifth of six recommended steps. Before it come the basic chatbot, the LLM integration, intent parsing (working out from the LLM's reply which action the user wants) and the REST API calls for meetings. Deployment to production follows it.

**Settings to confirm.** The LLM key is supplied as `ANTHROPIC_API_KEY`, or as `OPENAI_API_KEY` in its place. The server setting is `PORT=4000`.

**What the checklist asks.** The use case lists seven checks:

- The bot responds to natural language queries.
- Chat commands can create meetings.
- Meeting details come back to Team Chat.
- Buttons trigger the appropriate actions.
- LLM intent parsing works correctly.
- Failed API calls have error handling.
- Multi-turn conversation is supported.

**A request to try.** One of the use case's skill-chaining examples searches chat history with `/bot find messages about project alpha`. Three things happen in order. The zoom-team-chat skill, which provides the chatbot functionality, takes in the search query. The zoom-rest-api skill then searches the chat messages. Finally, zoom-team-chat shows the matching results along with links.